A technical writer at a network-monitoring company is drafting help text after a customer complained: "I'm already signed in to claude.ai, so why does your link ask me to log in?" Another customer has no Anthropic login at all.

The link is a Claude API enrollment link, which opens Anthropic's Verification Portal at `portal.anthropic.com` so an end customer can connect its user profile to its organization. The portal maintains a login session of its own. Being signed in to claude.ai or the Claude Console does not carry over, which explains the first complaint.

The customer signs in with an Anthropic account. Someone who has no account for the Claude Console or claude.ai creates one during this step. A person who belongs to several organizations chooses which one to link. The help text can cover those three points in that order.